**Picture first, question second**

The wording "What is in the above image?" refers to a picture placed ahead of the question, and Anthropic's vision example for the Claude Messages API is arranged that way. In the Python code, position one of the list is the image and position two is the text:

```python
messages = [
    {
        "role": "user",
        "content": [
            {"type": "image", "source": {"type": "url", "url": "https://platform.claude.com/docs/images/vision-example.jpg"}},
            {"type": "text", "text": "What is in the above image?"},
        ],
    }
]
```

Both items belong to one turn. The list that holds them is the `content` array of a single `user` message.